**Why is `text()` called twice in this Claude Java line, and can the end of it really be assigned to my own class instead of `String`?**

```java
ContactInfo contact = response.content().stream()
    .flatMap(block -> block.text().stream())
    .findFirst().orElseThrow().text();
```

Yes, the assignment is correct. Here `response` is a `StructuredMessage<ContactInfo>`, which the Claude Java SDK returns for structured outputs when the request was built with `.outputConfig(ContactInfo.class)`. The two calls do different jobs. The first, `block.text()` inside `flatMap`, picks out the text blocks among the response's content blocks. `findFirst().orElseThrow()` takes the first one. The closing `.text()` then returns the parsed object, typed as `ContactInfo`, so its fields are ready to read.